**Telling who blocked a tool call in the telemetry**

Oluwaseun builds dashboards from his company's Claude Code telemetry. Developers complain about blocked tool calls, and he cannot see whether a permission rule or auto mode's classifier, which judges tool calls in auto mode, made each decision.

Claude Code 2.1.301, released October 15, 2026, added fields to the OpenTelemetry `tool_decision` event that answer this. `classifier_verdict` and `permission_mode` let auto mode classifier decisions be told apart from permission rules. A third field, `classifier_category`, names the built-in rule that a classifier block matched. It is included when this variable is set:

```
OTEL_LOG_TOOL_DETAILS=1
```

Oluwaseun can split his charts by `classifier_verdict` and `permission_mode`. To break classifier blocks down by built-in rule, he has the variable set on the machines that report events and groups by `classifier_category`.